Hannah prints greeting cards and will be away at a craft fair on the day she wants her Etsy listings to switch to Valentine's Day tags, the search words attached to each listing. She would like to arrange the change now and have it happen later.

The Seasonal Planner for Etsy plugin in the Claude marketplace has a skill for this called `schedule-season-change`. It schedules seasonal tag changes so they go to Etsy listings on a chosen day, and it is meant for sellers who want holiday tags to go live later, on a date. Hannah can tell Claude the day she has in mind. If her plans shift, the same skill can show what is scheduled and cancel it.